# Reading `/etc/synthetic.conf` Before You Touch It

On macOS, `/etc/synthetic.conf` tells the system to create `/mnt` as a symbolic link, which a self-hosted Claude Managed Agents worker (beta) needs in order to mount memory stores at `/mnt/memory`. Once `/System/Volumes/Data/mnt/memory` exists and belongs to the worker's user, inspect the file:

```bash
cat -et /etc/synthetic.conf
```

In the output, `^I` stands for a tab and `$` marks the end of a line.

| What you see | What to do |
|---|---|
| `mnt^ISystem/Volumes/Data/mnt$` | The entry is there, so move on to creating the link. |
| A different line beginning with `mnt` | Stop, because something else on this Mac already defines `/mnt`. |
| A final line with no `$` | Run the newline command below, then add the entry. |
| Nothing, or `No such file or directory` | Add the entry. |
| Anything else | Add the entry. |

The newline command is:

```bash
echo | sudo tee -a /etc/synthetic.conf
```

The entry comes from this command, which creates a missing file and prints what it wrote. Run it a single time, as a second run adds a second line.

```bash
printf 'mnt\tSystem/Volumes/Data/mnt\n' | sudo tee -a /etc/synthetic.conf
```

The two columns pair the name `mnt` with the directory that contains `memory`, and a tab has to sit between them.

Next, turn the entry into a link without restarting, and check it:

```bash
sudo /System/Library/Filesystems/apfs.fs/Contents/Resources/apfs.util -t
ls -ld /mnt /mnt/memory
```

Look for `/mnt -> System/Volumes/Data/mnt` and for the worker's user as owner of `/mnt/memory`. These steps need administrator rights. A Mac without this setup gives little warning: the worker cannot create a store's directory, it fails the work item, and the session remains idle with no error event.